**Anthropic profile and federation credentials in Claude Code's ranking**

Anthropic profile and federation credentials are the credentials that the `ant` CLI and Workload Identity Federation use. In Claude Code's authentication precedence they sit sixth, directly above the subscription OAuth credentials from `/login`, which are the default for Claude Pro, Max, Ultra, Team, and Enterprise users. A profile written by `ant auth login` earns that position only when you name it in `ANTHROPIC_PROFILE`; left unnamed, it ranks below `/login`.